**Q: If my KMS key policy is wrong, when do I find out? I'm worried the attach call will succeed and things will break later. This is Claude Platform on AWS.**

You find out on the attach call. On Claude Platform on AWS, a customer-managed encryption key (CMEK) is validated against the Workspace at the moment it is attached. Attaching means sending the key's ARN as `external_key_id` to Update Workspace, `POST /v1/organizations/workspaces/{workspace_id}` in the beta organization API. A key-policy problem is reported as an error on that same request, so check the response, where the specific code appears in `error.details.error_code`.

Setting the field requires CMEK to be enabled for your organization. It is also write-once: a key that does attach cannot be detached or replaced.